An engineering manager at a game studio is writing a short note for his team about a feature the studio has just switched on in Claude. The developers want to know whether every kind of it works and whether it shows up in their coding tool. The studio is a Claude Enterprise organization with Zero Data Retention (ZDR) for Claude Code.

The feature is artifacts, and Anthropic's Claude changelog gives two limits for organizations like his. First, most artifact types work, but Claude Docs doesn't. Second, artifacts aren't available in Claude Code itself. His note can therefore send people to chat and Claude Cowork on desktop, where artifacts can be used once an Owner has turned them on, and tell them not to expect Claude Docs or artifacts inside Claude Code. ZDR doesn't cover artifacts.